**Telling apart failed Plugin uploads**

Two different problems can make a Plugin upload fail with HTTP 409, so the status alone does not say what went wrong. A client calling `POST /v1/organizations/plugins` (Create Plugin, which uploads an organization-owned Plugin and its first version) finds the distinguishing code in the response body at `error.details.error_code`. Error handling should also expect the general HTTP errors that any method can return. Only Claude Enterprise organizations can use this Plugins API endpoint; Claude Platform (Claude Console) organizations cannot, and neither can organizations with HIPAA readiness enabled.